**Q: I've run campaign ops for years, and in my experience these AI demos stay inside a single tool. I assume the campaign intake example in Anthropic's "Claude for Marketing Ops and Analytics" webinar is the same?**

No, the example crosses several tools. Anthropic's on-demand webinar "Claude for Marketing Ops and Analytics" walks through a campaign ops intake process built with Claude Cowork, which Anthropic describes as fully automated. The featured example is a webinar build that completes steps across multiple systems, using ones like Slack, Salesforce, HubSpot and Goldcast. Viewers are taught how to build this intake workflow themselves, alongside a second workflow for a weekly metrics report.